`sandbox_egress_restricted` is an error code that the Validate External Key endpoint of the Claude API's beta organization API can return. It comes with HTTP status 403, and the code itself is the value of `error.details.error_code` in the response body. This endpoint, which checks an external key config against the customer's KMS, can also return the general HTTP errors that any Claude API method can return.